**Finding out why a Claude Tag credential lookup failed**

A request for one credential of a Claude Tag Bundle can fail in two ways. It can produce one of the general HTTP errors that any Claude API method may return, or it can produce a code specific to the beta Get Bundle Credential endpoint, for example `claude_tag_writes_not_enabled`. To read a specific code, look inside the response body's `error` object, then `details`, then `error_code`: the full path is `error.details.error_code`.